**Four traits of an `is_error` reply to a browser call**

An error result is how an application using the Claude API's browser use tool (`browser_toolset_20260801`) answers a member call that failed. It sets `is_error: true`, explains the problem in text, echoes `"toolset_name": "browser"`, and contains no `browser_state` block, the structure that reports tabs and state changes on successful results.

```json
{
  "type": "tool_result",
  "tool_use_id": "toolu_013h2Q55HcNwVyapSpy2s5ZG",
  "toolset_name": "browser",
  "is_error": true,
  "content": "Error: javascript_exec is not enabled in this environment."
}
```